**Claude quoted a short label for one of my async calls. Can I treat that as evidence that the result it read was authentic?**

You can't. That label is likely the short reference that the Claude API assigns to each call when you use async tools on the Messages API. It isn't secret: it can turn up in Claude's responses or in its thinking, and anyone able to read those, including your end users, can see it. A matching reference proves nothing about whether a result is real.

While a call is running, text in another tool's output can imitate that call's result, and Claude sometimes accepts it. Gate risky steps such as deploys or refunds on your own records, filled from the approver or checking system itself.